A developer building a chat app on Amazon Bedrock decides which Claude model answers the user, perhaps Claude Sonnet or perhaps Claude Haiku. That choice is expressed in the request that the server sends through the Bedrock client, next to the user's message. AWS Bedrock has the chosen model process the request and produce the text. The value in the request that makes this selection is the model ID.